**Joining rules and identity provider groups are set per organization**

How people join a Claude organization and which identity provider groups it draws on are decided one organization at a time. A company with an existing Claude organization and a second one for its Claude Desktop 3P deployment makes both decisions twice. That remains true when the organizations have the same Primary Owner and therefore share single sign-on, the arrangement available when requesting an Enterprise Admin Console organization from Anthropic.